Missing a non-renewal deadline can commit a customer to another full year, and on a USD 2,400/year contract the deadline is easy to overlook. That reasoning makes a clause requiring written notice no less than 60 days before term end a red flag. Three remedies are offered: reduce the opt-out to 30 days, add a duty for the vendor to send a reminder, or alternatively calendar the deadline now. The advice comes from the worked SaaS agreement example for the contract-review skill in Anthropic's Small Business plugin.